**Would any old mail server work for sending risk detection alerts from self-hosted Claude Managed Agents?**

Only one that meets two conditions. First, the SMTP server has to offer STARTTLS, and its certificate must be one that your Managed Agents server trusts. Second, the Managed Agents server must reach the SMTP server directly. The port is 587 unless you choose another with `mail.port`; setting it to `465` stops the server from starting, since it connects only with STARTTLS.

A certificate issued by your own certificate authority is fine, but the Managed Agents server needs to be told about that authority. Add it to the server's trust, then restart the server. A restart fails any check that is running at that moment.